The lead in a Claude Code agent team is the session that coordinates the other instances, called teammates. It breaks work into tasks and assigns them to teammates automatically. If it isn't creating enough tasks, the user can ask it to split the work into smaller pieces. A load of 5-6 tasks per teammate keeps everyone productive, and it lets the lead reassign work when a teammate gets stuck. Agent teams are experimental and disabled by default.